An engineering director is tempted to let every team try whichever AI assistant it likes and see what sticks. She asks whether a big company has run that experiment. Delivery Hero did, according to a Claude customer case study. Starting in mid-2024, Delivery Hero entered an experimentation phase in which different teams piloted different AI solutions. Results were promising across the board. The drawback was organizational: with pilots scattered, the company found it hard to measure success consistently or to push for adoption at scale. Doubt also lingered. Many engineers within Delivery Hero's platform organization remained skeptical about the competitive edge of agentic engineering, meaning software work carried out by AI agents, until late 2025, when a new generation of models changed what was possible. Delivery Hero went on to centralize its approach using Google Cloud.